**State handles in MCP are not a protocol construct**

A state handle is an identifier that a Model Context Protocol (MCP) server mints and the model passes into later tool calls, such as the `basket_id` returned by `create_basket()` and used in `add_item(basket_id, ...)`. SEP-2567 (created 2026-03-11) deliberately introduces no protocol-level concept of a handle. From the wire's perspective, `basket_id` is an ordinary string. Handles have no schema or wire format of their own; they are a tool-design pattern, and the protocol change in SEP-2567 is the removal of sessions.